The MCP Progressive Disclosure Working Group explores how Model Context Protocol (MCP) primitives (Tools, Resources, Prompts, Tasks) might be organized, but it does not take on organization for security. That term means organizing primitives and disclosing them to clients based on each client's privilege level. The group regards this as an important problem while placing it beyond its own mandate.